# Worked example: an SSO session expires during Claude Code work on Claude Platform on AWS

Mira uses Claude Code with Claude Platform on AWS, the Anthropic-operated Claude API with AWS authentication. She authenticates with SigV4, meaning Claude Code signs requests with her AWS credentials.

**Morning.** Before launching Claude Code, she logs in with the AWS CLI:

```bash
aws sso login --profile my-profile
export AWS_PROFILE=my-profile
```

Her team chose SSO, though any method that puts credentials in the standard locations would serve.

**Afternoon.** Her SSO credentials expire in the middle of a session and requests fail. A claude.ai sign-in is no way out: on Claude Platform on AWS, `/login` and `/logout` don't sign a user into a claude.ai subscription, since authentication comes from AWS credentials or a workspace API key.

**The fix.** Mira adds the `awsAuthRefresh` setting, which holds her login command, to `~/.claude/settings.json`:

```json
{
  "awsAuthRefresh": "aws sso login --profile my-profile"
}
```

**What changes.** The command now runs in three situations:

1. Her SSO credentials expire mid-session. Claude Code re-runs the login command and retries rather than failing.
2. Claude Code starts and can't validate her existing AWS credentials. It runs the command at startup.
3. She asks for a refresh. She runs `/login`, picks **3rd-party platform**, and chooses **Claude Platform on AWS · refresh credentials** under **Using 3rd-party platforms**. Claude Code executes the configured command and re-reads her AWS credentials, and she doesn't have to restart.